Twenty tools, named after employees and departments, reviews, updates, feedback, goals, grow competencies and one-on-ones, make up the tool list of one performance-management plugin on the Claude marketplace. Names such as `list-departments`, `find-reviews`, `find-feedback` and `list-goals-for-employees` show that spread. The plugin is Lattice, which connects Lattice data into Claude.